**The wrong registry type**

Celia scripts Windows deployments for an insurance broker. Her script stored a list as a multi-line string and another setting as an expandable string. Claude Desktop on third-party (3P) now ignores both, although the names are spelled correctly.

The value types are the cause. The app doesn't read `REG_MULTI_SZ`, `REG_QWORD`, or `REG_BINARY` values, and a configuration key written as one of them counts as unset.

`REG_EXPAND_SZ` should be avoided for a further reason: the app can't read such a value, yet it makes the app treat machine policy as present. That matters because when machine policy is present under `HKLM\SOFTWARE\Policies\Claude`, the app ignores the user hive, `HKCU\SOFTWARE\Policies\Claude`, entirely.

Celia should rewrite both values as `REG_SZ`, with the list as a JSON array encoded as a string. `REG_DWORD` is also accepted for boolean and integer keys.